A travel-booking company gives its agents credentials for partner services through vaults on a self-hosted Claude Managed Agents server. The operations team already keeps every other secret in AWS Secrets Manager and would like these credentials to live there too.

`secret_store.type` chooses the secret manager that holds vault credentials. It has no default, and when it is unset the credentials remain in the server's database. Four values are accepted: `aws_secrets_manager`, `gcp_secret_manager`, `azure_key_vault` and `hashicorp_vault`. The matching environment variable is `CMA_SECRET_STORE__TYPE`.

For the travel company, the YAML settings file would contain:

```yaml
secret_store:
  type: aws_secrets_manager
  prefix: booking-agents/
  region: us-east-1
```

Choosing a type also makes `secret_store.prefix` mandatory, which sets how each secret's name begins. AWS Secrets Manager additionally requires `secret_store.region`. The servers need a restart after the settings file changes.